On Claude Platform on AWS, the beta Update Work Item endpoint, which patches a work item's metadata, lives on a regional host and uses SigV4 signing with AWS credentials in place of a Claude API key. The request also carries a session token header and a workspace ID header:

```bash
curl https://aws-external-anthropic.$AWS_REGION.api.aws/v1/environments/$ENVIRONMENT_ID/work/$WORK_ID \
    -H 'Content-Type: application/json' \
    -H 'anthropic-version: 2026-10-21' \
    -H 'anthropic-beta: managed-agents-2026-04-01' \
    --aws-sigv4 "aws:amz:$AWS_REGION:aws-external-anthropic" \
    --user "$AWS_ACCESS_KEY_ID:$AWS_SECRET_ACCESS_KEY" \
    -H "x-amz-security-token: $AWS_SESSION_TOKEN" \
    -H "anthropic-workspace-id: $ANTHROPIC_AWS_WORKSPACE_ID" \
    -d '{
          "metadata": {
            "foo": "string"
          }
        }'
```